**What `SKILL.md` contains**

The `SKILL.md` file of an Agent Skill holds two kinds of content. The first is metadata, which must include at least `name` and `description`. The second is a set of instructions that tell an AI agent how to perform a specific task. Agent Skills is the open format in which each skill is a folder, and `SKILL.md` is that folder's required file.